**The team's common workspace has no equivalent**

Gil leads a five-person permitting team that worked from one common project in Claude for Government Web, the web app. As everyone moves to Claude Desktop connected to Claude for Government, he looks for a way to invite his teammates into the copy he imported and finds none.

Claude Desktop has no shared projects, so a team that used one in the web app has to replace it. The web app import also limits what carries over. Because Gil created the project, his import copies it with its instructions and the files he added, while files that other people added to it stay behind. His teammates can't import the project at all, since the import excludes projects that other people shared with them.